Document Skills, Example Skills and the Partner Skills Directory are the three collections of production-ready skills named in Anthropic's Complete Guide to Building Skills for Claude. Document Skills cover PDF, DOCX, PPTX and XLSX creation. Example Skills show various workflow patterns. The Partner Skills Directory has skills from partners such as Asana, Atlassian, Canva, Figma, Sentry and Zapier. The guide invites builders to clone them, modify them for their use case and use them as templates.